**`sandbox.autoAllowBashIfSandboxed`**

With Claude Code sandboxing enabled, setting `sandbox.autoAllowBashIfSandboxed` to `true` lets sandboxed Bash commands run without prompting. The sandbox substitutes for the whole-tool prompt, so this holds even with a bare `Bash` or `Bash(*)` ask rule. Plan mode skips the substitution, and so does auto mode on v2.1.345 or later. Content-scoped ask rules like `Bash(git push *)` still force a prompt, and some other sandboxed commands can go through the regular permission flow. Commands that won't run sandboxed, such as excluded commands, respect the bare `Bash` ask rule as usual.